Sorting a team's notes into themes, mapping out a plan, and converting a brainstorming board into a doc or deck are the three tasks Anthropic listed for Claude when it announced general availability of its shared board feature. That feature is Claude Whiteboards, where the team and Claude brainstorm together on one board.